Because professors vary and rotate their topics, and because a shift in the syllabus can push down material that past years emphasized, an exam forecast can only guide how study time is weighted. It is not a prediction, and the student is warned to expect surprises on the exam. That warning is the last part of the forecast template, under the heading `[UNCERTAIN — framing]`, in the law-student plugin's `exam-forecast` skill from Anthropic's claude-for-legal GitHub repository.